Before letting an AI agent loose on a decade of thesis analysis scripts, a graduate student in ecology wants to know what could go wrong. Anthropic names the risk directly for Claude Code, its tool in which Claude writes, tests and debugs code alongside a developer. To do that work, Claude navigates the codebase, edits multiple files and runs commands to verify its results. According to Anthropic, granting this much access to a codebase and its files can introduce risks, especially in the case of prompt injection. One example Anthropic gives is Claude deleting files that the user didn't intend to delete. Anthropic's October 8, 2025 answer was two features built on sandboxing, pre-defined boundaries for Claude's work: a sandboxed bash tool and Claude Code on the web.